**"Access restricted by network policy. Contact IT Administrator."**

Someone who sees this message with a 403 status while using Claude is on a network whose allowlist doesn't include their organization. The full response reads:

```json
{
  "type": "error",
  "error": {
    "type": "permission_error",
    "message": "Access restricted by network policy. Contact IT Administrator.",
    "error_code": "tenant_restriction_violation"
  }
}
```

The block comes from Tenant Restrictions, a feature that Enterprise plans and Console organizations use to allow only approved accounts, and its error code is `tenant_restriction_violation`.